Three collaboration abilities of a Claude Managed Agents agent share one place in an Anthropic Terraform provider configuration: passing tasks to subagents, launching workflow runs, and asking an advisor model. Their settings are named `subagents`, `workflows`, and `advisor`. They are nested inside a wrapper object named after a dated type, `multiagent_20261001`, and that wrapper is the sole key of the `multiagent` argument on the beta `anthropic_beta_agent` resource. In this example, a `self` entry permits delegation to copies of the same agent:

```hcl
multiagent = { multiagent_20261001 = { subagents = { enabled = { predefined_agents = [{ self = {} }] } } } }
```